Devon maintains a Model Context Protocol (MCP) server for a design agency and has been shipping workflow instructions for agents through a homemade naming scheme. Before investing more in it, he wants the exact name of the official approach and the place where it is kept up to date.

The official approach is the MCP Skills extension, and its identifier is:

```
io.modelcontextprotocol/skills
```

Skills here means agent skills, which are rich, structured instructions for agent workflows. The Skills Over MCP Working Group maintains the extension in the GitHub repository modelcontextprotocol/ext-skills, at https://github.com/modelcontextprotocol/ext-skills. When Devon compares his own scheme with the standard, or searches for the extension by name, `io.modelcontextprotocol/skills` is the exact string to use, and modelcontextprotocol/ext-skills is the repository where the working group publishes the specification.